A two-person team runs a trip-planning app. Their inexpensive model writes pleasant itineraries, but it sometimes orders the days badly. Their workaround is to stop the run, send the draft to a smarter model in a second API call, and paste its notes back.

The Claude API has a server-side tool for this pattern: the advisor tool, currently in beta. It pairs a faster, lower-cost model, called the executor, with a higher-intelligence model, called the advisor. The advisor gives strategic guidance mid-generation, while the executor is still producing its answer.

For the itinerary app, the team could set `claude-haiku-5-5` as the request's top-level `model` and add this tool definition, which makes Claude Opus 5.6 the advisor:

```json
{
  "type": "advisor_20260301",
  "name": "advisor",
  "model": "claude-opus-5-6"
}
```